Two tools, `search_products` and `render_products_carousel`, make up the full tool list shown for a Claude plugin meant for finding items around a user's city and having them delivered. That plugin is Glovo, whose entry in the Claude marketplace on claude.com names exactly these two under its Tools section.